"Analytics API key" and "Compliance Access Key" both refer to Enterprise Admin API keys, the admin credentials of a Claude Enterprise organization. The label follows from the scopes (the permissions selected at creation). An Analytics API key holds `read:analytics` and no other scope. A Compliance Access Key holds Compliance API scopes exclusively. You create either one by following the usual steps for an Enterprise Admin API key.